So that a draft matches the user's own way of keeping minutes, four features are copied from the seed minutes (the minutes the house format was learned from): structure, header, resolution language and how much discussion detail appears. Falling back on a generic layout is ruled out. The house format is read from `~/.claude/plugins/config/claude-for-legal/corporate-legal/CLAUDE.md`. This rule for Claude is Step 4 of board-minutes, a skill in the corporate-legal plugin that Anthropic publishes in the claude-for-legal GitHub repository.